A prototype that successfully calls `/v1/compliance/activities` has proved the endpoint works but has not yet settled its architecture. It still needs a method for consuming the Activity Feed, a way to correlate what it produces with a security information and event management (SIEM) system, and a location for long-term copies of both activity and content. Those three items are the design choices of a production Compliance API integration on Claude Platform.